Six steps take a user's description of needed data to finished SQL in Anthropic's Data Analyst plugin. Three come before any SQL is written: understanding the request, determining the dialect and, if a warehouse is connected, discovering its schema. Writing the query is step four. Presenting it is step five, and the sixth is an offer to execute it. This sequence is the workflow of the plugin's `/write-query` skill.